**My Go chatbot resends the entire conversation to Claude on every request, and the payloads keep growing. Can the server hold the history instead?**

Yes. The Anthropic Go SDK (anthropic-sdk-go) has a beta feature for this called a message thread. A message thread keeps the conversation on the server, so each request carries only the new messages instead of the whole history. You create one with `client.Beta.Messages.NewThread(...)` and then call `thread.Send` once per turn, passing just what the user said this time. On the tenth turn you send the tenth user message alone, because the earlier exchanges are already stored server-side. Message threads are in beta, and they live under `client.Beta.Messages`.